Hana, a technical writer at a software vendor, drafts an internal wiki entry that reads, "Everything about our Claude usage stays on Azure." A reviewer marks the word "everything."

Her company runs Claude Desktop on third-party (3P) mode, in which the app routes model inference through a configured provider, with a Microsoft Foundry deployment under the Hosted on Azure option. For that option, Anthropic processes prompts and completions on Azure infrastructure and stores retained content there. Operational data is handled differently: data that contains no prompts or completions is stored on Anthropic's systems outside Azure. Examples are safety classifier scores, identifiers, and usage and billing data. Hana's corrected entry needs two statements, one placing prompt and completion processing and retained content on Azure infrastructure, the other placing this operational data on Anthropic's systems.